# Self-check: true or false on preserved thinking with the 5.5 models

These statements concern `thinking` blocks replayed to the Claude API. A model uses a replayed block only when it reads blocks from the producing model; otherwise the block is dropped with reason `model_binding_mismatch`.

**1. Handing a Claude Opus 5.5 session to Claude Sonnet 5.5 keeps the reasoning.**
False. Claude Sonnet 5.5 reads Claude Sonnet 5, Claude Opus 4.8, Claude Haiku 4.5, earlier models and Claude Haiku 5.5. It does not read Claude Opus 5, Claude Opus 5.5, or any Claude Fable or Claude Mythos model. Such a move drops the blocks and returns 200, whether `prefix_mismatch_behavior` is `"error"` or `"drop_block"`.

**2. Handing that session to Claude Sonnet 5.6 keeps it.**
True. Six other models read Claude Opus 5.5 blocks: Claude Opus 5.6, Claude Sonnet 5.6, Claude Fable 5.1, Claude Fable 5.2, Claude Mythos 5.1 and Claude Mythos 5.2. With these, `input_transformations` is `[]`. Every other destination, Claude Opus 5 included, drops the blocks with a 200.

**3. Claude Sonnet 5.5 offers `drop_block` in every thinking mode.**
False. The type below stands in for `"disabled"` on this model:

```json
{"type": "between_tools"}
```

Combining it with `block_binding` produces a 400, so `drop_block` is not available in that mode. A client either keeps the history append-only or removes the thinking blocks starting at the edited turn.

**4. Without `block_binding`, failed blocks in `"between_tools"` mode are invisible.**
False. On a Claude Sonnet 5.5 request that gets no error, the preserved-thinking beta header alone is enough to list the blocks that failed the prefix check (the test that earlier conversation is unchanged) as `thinking_mismatch_allowed`.